**Briefing: how grow-pipeline defines a usable prospect list and message**

*Subject.* Grow-pipeline, a skill in Anthropic's small-business plugin (GitHub repository anthropics/knowledge-work-plugins), chains a web-based market read with three other skills: `lead-finder` for the list, `outreach-composer` for the copy and `crm-autopilot` for the record. Four of its rules concern the quality of what Claude produces.

*Market research comes first.* Claude is told not to skip the market step in order to reach the list faster. Each prospect row carries a reason to call, and the market read is what makes those reasons specific instead of generic.

*Length is not the goal.* The list step aims at 40 to 60 ranked companies, and the skill forbids padding. Its illustration uses a sample owner: "Forty researched rows Ray Okonkwo will actually call beat five hundred scraped ones he bounces off."

*A mail merge is not personalization.* Dropping a company name into a template does not make a message personal under this skill. The test is simple: a message that could go to anyone with two words changed is not ready.

*Nothing is invented.* A fabricated email address, phone number or competitor fact is barred from the chain at every step, from the market read through to the CRM log.

*How the rules fit together.* The market read supplies specific reasons for the rows, and those ranked prospects with their reasons are the input to the outreach step. Skipping the research would leave generic reasons, which is the outcome the first rule names. The ban on fabrication means that the specifics have to come from real research and real records.